**Q: I want to parse the Prior Authorization Review skill's `waypoints/assessment.json`. What shape do the per-criterion results and the policy info take?**

In that file, written by the Intake & Assessment subskill of the anthropics/healthcare skill, `criteria_evaluation` is a list with an entry for each coverage criterion. An entry holds the criterion, a status of MET, NOT_MET or INSUFFICIENT, the evidence, notes and a confidence from 0 to 100. The `policy` section holds the policy ID, title, type (LCD or NCD, the Medicare coverage policy types), contractor and covered indications.

```json
"policy": {
  "policy_id": "...",
  "policy_title": "...",
  "policy_type": "LCD/NCD",
  "contractor": "...",
  "covered_indications": ["...", "..."]
},

"criteria_evaluation": [
  {"criterion": "...", "status": "MET/NOT_MET/INSUFFICIENT", "evidence": [...], "notes": "...", "confidence": 0-100}
]
```